When a chat changes models after a block and a different model writes the answer, that answer is billed as an item of its own, using the responding model's rates. The rule holds for people who are opted into automatic model switching, the setting labeled "Switch models when a message is flagged", on Claude Sonnet 5.5 and Claude Sonnet 5.6. Anthropic calls these re-run messages fallback requests.